Nobody at a sheet-music publisher changed any defaults when they installed a self-hosted Claude Managed Agents server for their cataloging agents. The administrator believes that anything an agent writes and executes stays on the worker machines, and has sized and monitored the server on that basis.

One feature doesn't fit that picture. Dynamic workflows, a beta feature, run agents' scripts inside the server itself. They are on by default on a self-hosted server, so an untouched installation like the publisher's already has them active. The administrator has a choice to make rather than a setup step to complete: decide whether to keep dynamic workflows on. Keeping them on means accepting that agent-written scripts execute within the server, so the decision is best made knowingly when the server is first set up.